`x-mcp-header` values must be unique within a tool under Model Context Protocol (MCP) proposal SEP-2243 (created 2026-02-04, Final). The annotation designates a tool parameter for mirroring into an `Mcp-Param-{name}` HTTP header on Streamable HTTP, and each value MUST be case-insensitively unique among all `x-mcp-header` values in that tool's `inputSchema`. This pair in one schema therefore violates the rule:

```json
"x-mcp-header": "Region"
"x-mcp-header": "region"
```

The current MCP specification, not this historical SEP, is the authoritative reference.